**Q: I'm sketching the data flow before writing any code. In the Zoom plugin's Linux transcription bot, audio goes from the SDK bot to AssemblyAI as raw PCM, right? What else is in the pipeline?**

Yes, that matches the architecture in the "Transcription Bot (Linux)" guide of the partner-built Zoom plugin for Claude. The flow has four stages: a meeting starts, a Zoom Meeting SDK bot running on Linux/Docker takes part in it, the bot produces a raw PCM audio stream at 32kHz, 16-bit, and that stream goes to a transcription service, shown as AssemblyAI. Three numbered steps accompany the flow. First, get an OBF token (used to join external meetings) through the REST API. Second, call StartRawRecording. Third, store the transcript.